**The `null` row in a usage report grouped by `user_profile_id`**

The `null` row covers usage that named no user profile, meaning no end customer ID. It appears when you call the usage endpoint of the beta Usage and Cost Analytics API with this parameter, on the Claude API or Claude Models on Google Cloud (Anthropic managed):

```text
group_by[]=user_profile_id
```

The row also counts usage that isn't a request, such as code execution container time. To separate that out, group by `product` too and ignore rows whose `product` is `null`. A report with only a `null` row might be leaving out your user profiles, so use other checks.